An application architect at a federal agency is sketching a document-review tool and needs to know which ways of reaching an AI model keep the project inside a federally assessed cloud. The relevant program is FedRAMP, which certifies cloud services (IaaS, PaaS, SaaS).

According to Anthropic, customers requiring FedRAMP compliance must either use Claude for Government, its FedRAMP High offering, or access Claude models through a FedRAMP-authorized cloud service provider. The two provider routes are Amazon Bedrock in AWS GovCloud and Google Cloud Vertex AI with Assured Workloads. The reason lies in what gets certified: AI models are software components, not cloud services, so Claude models deploy within authorized environments and customers maintain their compliance posture through the hosting platform. Claude Enterprise and the Claude API from Anthropic are not FedRAMP authorized today.